**Hosting the MCP server yourself does not change eligibility**

Running cloudflared, the proxy and the upstream Model Context Protocol servers inside one's own network determines where those components live, but the feature's data handling status on Claude Platform stays fixed. MCP tunnels, the research preview that this stack belongs to, are ineligible for zero data retention. The result for HIPAA is identical: the tunnels are not HIPAA eligible.